The organization webhooks feature of Claude Platform lets you register an endpoint, meaning a URL, to which Anthropic sends events about your organization. One example is an event about an encryption key that stops working. Its status on the Claude API is beta, and the beta header that goes with it is `webhooks-2026-10-07`. Your organization needs the feature turned on before its requests succeed; otherwise they return a `404`.